Priyanka maintains a proxy that sits in front of several Model Context Protocol (MCP) servers. It reads a header on each request to track which ongoing connection the request belongs to, and she wants to know whether that logic has a future.

The header is `Mcp-Session-Id`, and SEP-2567, "Sessionless MCP via Explicit State Handles" (Final, created 2026-03-11), removes it. The proposal takes the session concept out of MCP entirely: the header goes, the specification language on session lifecycle and session-scoped behavior is deleted, and the protocol becomes sessionless at every layer.

Under that design, her proxy has no protocol session to track. Servers that need state across tool calls return an identifier from a creation tool and accept it as an argument later. SEP-2567 is preserved as a historical record of the design as accepted, so Priyanka should check the current MCP specification and its changelog for authoritative requirements.